Checking that a Claude Managed Agents session really reaches a tunneled MCP server takes one request: have the agent run any tool that server offers, and watch for the call and the result after it. Before that test, the session must be created in the Claude Console with only the vaults it needs attached. Drop the rest under **Credential vaults**, confirm your authorization with the checkbox if a vault stays, and finish with **Create session**. MCP tunnels on Claude Platform are in research preview.